**Connected, yet no tools**

Yuki is a research engineer who added her lab's database service to Claude Code under the name `labdb`. When she checked on it, the status began with the word "Connected" but carried an exclamation mark, and she couldn't tell whether that counted as success.

The service is an MCP server, which provides tools to Claude Code over the Model Context Protocol. The `claude mcp list` command showed Yuki this status:

```text
! Connected · tools fetch failed
```

It means the server connected but couldn't list its tools. The ready-to-use status is `✔ Connected`, so something still needs fixing. The error detail comes from `claude mcp get <name>`, using the name she gave the server when she added it:

```bash
claude mcp get labdb
```

Yuki should read that detail first, because it shows the error behind the failed tool listing.